**Typing a file path that begins with a slash in Claude Code**

If you write a path like `/tmp/notes.md` in the middle of a Claude Code prompt, no command list stays open, even though a slash after a space is what triggers command suggestions there. The reason is the rule behind those suggestions: only commands whose names begin with the letters you entered qualify. That prefix rule governs mid-prompt command completion.